**Two telemetry views for Anthropic's Claude Tag data agent**

The telemetry from Anthropic's Claude Tag data analytics agent in Slack feeds two views. The adoption view tracks what fraction of agent queries route through the governed layer rather than ad hoc SQL, by surface and domain. The correctness view tracks the rate of 👎 reactions and corrections by domain. In its August 13, 2026 article, Anthropic's data team described the correctness measure as the online proxy for accuracy between eval runs.